The `device-code` Entra ID sign-in flow, and an empty flow setting, have a Claude Code developer in an Enterprise Admin Console organization enter a code from Claude Code on Microsoft's page in the browser. Claude Code then asks for confirmation. "Yes, continue" is correct only if Claude Code shows the developer's own account, or shows no account and the developer entered the code themselves. In any other case the answer is "No, cancel". In `claude auth login --organization-gateway`, typing y and pressing Enter stands for "Yes, continue", and Enter alone stands for "No, cancel".